The SPIFFE library inside a car-rental FAQ bot can't find the local identity agent once the bot is deployed to Kubernetes. The bot fetches its JWT-SVID, a short-lived identity token, through a token provider function and exchanges it for Claude API access with Workload Identity Federation.

The application container needs a path to the Idira Secure Workload Access (SWA) Agent's socket. Add a `hostPath` volume that mounts `/tmp/swa-agent/public` at that same path in the application container, then tell the library where to connect:

```bash
export SPIFFE_ENDPOINT_SOCKET="unix:///tmp/swa-agent/public/api.sock"
```

If the bot later moves to a VM or a bare-metal host, the value becomes `unix:///run/swa-agent/api.sock`.

Limit which processes can reach the socket. Any process able to fetch this workload's JWT-SVID can call the Claude API as the workload.